**Distributing a skill whose files must keep their exact characters**

Some skills only work if their text stays intact, for example a skill that includes a Windows batch file or a hashed file. With skill scanning on, Claude Desktop on third-party (3P) alters such characters when users save the skill themselves. The administrator's route is to read through the skill's files first and then package the skill in a plugin served from the organization's plugin marketplace or from the organization plugins directory, where the app neither scans nor edits the files.